**I figured my MCP client would call Claude, run the tool it asks for, call Claude once more and be finished. Why would the Kotlin version need a loop?**

A single round trip is not enough, for two reasons. Claude, which is `claude-haiku-5-5` in the Kotlin MCP client tutorial, can ask for several tools within one turn, and it can ask for more once it has read their results.

The tutorial's query-handling function, `processQuery`, therefore loops. Each pass executes every tool that was requested, returns all of the results to Claude in one message, and examines the new response. The loop ends when Claude replies with no tool calls or when the turn cap is reached:

```kotlin
private const val MAX_TOOL_TURNS = 10
```

That tutorial targets MCP protocol version 2025-11-25.